Anthropic has turned on a Claude Code feature, but the session you open next doesn't have it. That first session following Anthropic's change is one of three cases where a feature may be absent, alongside the first session after installing Claude Code and the first after upgrading to a version that adds the feature. All three involve features that Claude Code enables through flags it fetches from Anthropic, which are known as flag-gated features.